Marta runs operations at a small furniture importer. A colleague has suggested an add-on for Claude that helps plan connections between business software, and before trying it she wants to know who made it and whether anyone has checked that the maker is who it says it is.

The add-on is API Connections - Automations.app, a plugin in the Claude marketplace. Its listing names Automations.app as the maker and places it in two categories, Data and APIs. The listing shows its developer tier as Verified, and explains that Verified plugins come from developers whose identity Anthropic has verified. That answers Marta's question about who stands behind the plugin: the label concerns the identity of the developer. She can confirm these details at https://claude.com/marketplace/plugins/api-connections-automations-app, where an "Add to Claude" link opens in a new tab.